An ID that begins with `tkey_` identifies a project tag key in the Claude Admin API for project tags, a beta for eligible Claude Enterprise organizations. To tell List Project Tag Values which key to read, the caller places that ID in the URL path, as a string, in place of the placeholder:

```
/v1/organizations/apps/project_tag_keys/{project_tag_key_id}/values
```

The path parameter that receives it is named `project_tag_key_id`.